Server-side fallback involves a field or header that some model gateways reject. On a self-hosted Claude Managed Agents server, this can happen when the default `anthropic` provider stays in place and `ANTHROPIC_BASE_URL` holds the gateway's address. The symptom is that all turns fail. If the rejected fallback field or header is the cause, edit the server's settings file so that `inference.model_fallback` is `false`.